**Q: I already call the Messages API from Python. What would the Claude Agent SDK actually save me?**

Mostly the plumbing. Everything in Anthropic's Agent SDK workshop, which uses the SDK's Python API, can be built on the raw Messages API. There, though, you write the agentic loop yourself, the one that keeps going while the model asks for tools:

```python
while stop_reason == "tool_use":
    ...
```

With the Agent SDK you skip that loop and subscribe to a message stream instead. Session management, retry and streaming also come out of the box. The workshop puts the saving at roughly 50% fewer lines of code for equivalent behavior, which is a rough estimate rather than a measured guarantee.